**A 503 `overloaded_error` just means the servers are busy, so can my Compliance API worker wait out "cannot currently evaluate retention overrides"?**

Load isn't the cause of this one. "The local-sessions index cannot currently evaluate retention overrides for this page. Try again later." means a retention or data-handling setting covering one or more sessions in your requested range couldn't be evaluated yet. It concerns local sessions, which run on users' machines. The retrieve and messages endpoints word it `for this session` in place of `for this page`.

The condition comes from the data and settings of the organization that ran the session, and it can last for an extended period. Don't keep a pagination walk open waiting for it to clear; come back on a later run.